**Saw "prompt chaining" in a job posting for Claude work. What is it, and when would a team still use it?**

Prompt chaining means breaking one task into a sequence of API calls to Claude, made one after another. It is needed less often than the name's popularity suggests. On current Claude models, including Claude 4.6 and later, adaptive thinking and subagent orchestration (Claude delegating work to specialized subagents) let Claude handle most multistep reasoning internally.

Two situations still favor an explicit chain. One is when you need to inspect intermediate outputs, such as viewing the facts extracted from a support ticket before a reply gets written. The other is when you need to enforce a specific pipeline structure, such as extraction, then classification, then reply, always in that order.